**`content_scan` when a `warn` version is allowed**

`content_scan` is the object in which the Claude Enterprise Plugins API reports a plugin version's content scan result. In claude.ai, organization owners and members whose custom role can manage **Libraries** can allow versions. Doing so for a failed scan can make the API report `completed` with `warn`. Doing so for a version whose scan already reads `warn` has no effect on the object, and `content_scan` stays as it was.